At a travel-booking startup, an engineer maintains hand-written code that lets Claude search flights and hotels. The code checks whether Claude asked for a function, runs it, packages the output, resends the conversation, and retries failures. The plumbing has become tedious to maintain.

The SDK tool runner on Claude Platform covers this work. With the Messages API, a `stop_reason` of `tool_use` means Claude is calling a tool, and the application has to run it and return the result. The tool runner handles that tool execution automatically: it manages the `tool_use` loop, formats the results, and takes care of retries.

For most use cases, the tool runner is simpler than a manual loop and needs much less code, so the engineer can replace the hand-written loop with it. One limit applies: the tool runner does not support async tools.